### `Grep` output shape across modes (Python Agent SDK)

`Grep`, the regular-expression search tool in the Python Agent SDK, returns one dict shape in every output mode, and the `output_mode` input decides which optional keys are present. The `mode` key names the mode that was used. `numFiles` is the number of files in the result and is always 0 in content mode. `filenames` lists matching files in `files_with_matches` mode and is empty in the others. `content` holds matching lines in content mode or per-file counts in count mode.

```python
# Excerpt of the Grep output
{
    "mode": "content" | "files_with_matches" | "count" | None,
    "numFiles": int,
    "filenames": list[str],
    "content": str | None,
}
```